# Briefing for a biostatistician reviewing a drafted protocol

A protocol drafted with Anthropic's clinical-trial-protocol skill (anthropics/life-sciences) is meant to reach a biostatistician before the study starts. The skill tells Claude to include this disclaimer: "Sample size calculations are preliminary and subject to biostatistician review and validation prior to study initiation. Final sample size may be adjusted based on updated assumptions or regulatory feedback."

**Sample size (Section 9.2).** The assumptions should be backed by similar trials, each cited with its NCT number, and the software used should be named, for example nQuery, PASS, R or SAS PROC POWER. The sample is powered for the primary efficacy endpoint only. The draft acknowledges that the study is not formally powered for multiple comparisons across all secondary endpoints, and where power is limited those analyses may be considered exploratory and hypothesis-generating.

**General approach (Section 9.4.1).** Alpha is 0.05, two-sided unless specified, and treatment effects come with 95% confidence intervals. Categorical data appear as n (%); continuous data appear as mean ± SD, median, range/IQR, min and max. Pre-specified covariates include age, sex, the baseline value of the primary endpoint and the stratification factors. Claude is instructed to produce every subsection from 9.4.1 to 9.4.9 with detailed methods.

**Multiplicity and robustness.** The primary endpoint carries no multiplicity adjustment, but multiple primary endpoints require a stated adjustment method or a hierarchical testing order. The 2–5 secondary endpoints, analyzed in the Intent-to-Treat population (all randomized participants), use hierarchical testing in a specified order, a Bonferroni/Holm adjustment, or no adjustment with the results treated as exploratory. Sensitivity analyses for the primary endpoint are per-protocol, complete case, alternative missing data methods and unadjusted.